`404` with a valid key, on the Access Transparency transparency log endpoints (beta, Compliance API), can mean that the key has no log to read. Three situations produce it and are intentionally indistinguishable: the organization lies outside the key's scope, it does not exist, or its log has not been created yet. Leaving Access Transparency is not among them. A disenrolled organization's log goes on being served at the same endpoints, and enabling Access Transparency again continues that same log.